**What's the catch with self-hosted Claude Managed Agents?**

Two things: operational work and feature gaps. You run and secure a server, its database, and your sandboxes (the isolated workspaces where the agent's tools execute), and you install each release yourself. Separately, some features exist only on the hosted service, which is the service as Anthropic runs it, so check the differences from the hosted service before you decide.

That cost buys storage of agents, sessions, and session history on your infrastructure, and your choice of inference provider for model calls. A team that only needs tools running on its own machines can use self-hosted sandboxes instead, where Anthropic runs the service.